Jonas heard from a former classmate about a speedier setting for the coding assistant. At his new job, on the company's claude.ai Team plan, he can't use it and wonders whether his plan lacks it.

The setting is Claude Code fast mode, and a Claude subscription does include it. On Team and Enterprise plans it is Owner-enabled, so Jonas should ask his organization's Owner to turn it on. Other providers have different rules. On the Anthropic Console fast mode is available, though Opus 5 needs provisioning. Google Cloud (Anthropic managed) and Google Cloud (Google managed) both offer it with conditions. It is unavailable on Amazon Bedrock, Claude Platform on AWS, and Microsoft Foundry, so a developer on any of those three would need a different provider to use it.